**"Overthinking" and simple tasks**

Because "overthinking" makes a model less effective, Anthropic's team pays close attention to it when training models. For Claude Code users, raising the effort level tilts Claude toward double-checking extra hypotheses and confirming that its work is correct, yet Claude generally won't pad its usage artificially when the task is simple. Lydia Hallie, a member of technical staff on the Claude Code team, makes both points in an article dated July 7, 2026 on choosing a model and effort level in Claude Code.